**Q2 of the launch-your-agent interview: done**

Q2 in the launch-your-agent skill's interview asks a founder what "done" looks like. It comes only after the job is understood, under its own step named "Outcome & evals". The answer maps to the Claude Managed Agents Outcome, made up of a `description` of the task, a markdown rubric of per-criterion checks, and `max_iterations`. The skill calls for 3–6 explicit criteria, each independently gradeable, and derives the rubric from a known-good past example if the founder has one.